The Common Room Prospector usage guide sets a rule for large result sets, defined as 50 or more results: Claude is to return the count first and offer a way to narrow the search. Its sample wording is "I found 500 results. Want to narrow by size or tech stack?" The guide is part of the prospect skill in the partner-built Common Room plugin in anthropics/knowledge-work-plugins.